Priya leads a small team at a logistics company and has to split up the work of connecting a client app to the warehouse system. She wants a list of the moving parts before assigning anyone.

The Model Context Protocol (MCP), specification version 2026-07-28, is organized into seven components that serve as that list:

- **Base Protocol**: core JSON-RPC message types.
- **Versioning and Compatibility**: protocol version negotiation, extension negotiation and interoperability with earlier revisions.
- **Message Patterns**: request and response, multi round-trip requests (MRTR), and subscribe and notify.
- **Authorization**: authentication and authorization for HTTP-based transports.
- **Server Features**: resources, prompts and tools exposed by servers.
- **Client Features**: elicitation; sampling and root directory lists are deprecated.
- **Utilities**: argument completion and pagination; logging is deprecated.

Priya must staff the first three components, which every implementation has to support. The other four depend on what the application needs.